Cache-aware ITPM is the reason that the **Input** figure in a higher-limits request excludes tokens read from the cache. For most models, those cache reads don't count toward input-token limits. When an organization on Claude Models on Google Cloud (Anthropic managed) fills in **Peak tokens per minute** in the Claude Console's **Request higher limits** form, it leaves them out of **Input** and reports its per-minute peak. Daily totals are the wrong figure for this field.